An organization that runs Claude Desktop on third-party inference and wants Claude to work with its BigQuery data connects Claude to an MCP server hosted by Google. The setup has two parts: an OAuth client from the organization's own Google Cloud project, and a server entry that an admin adds in the Enterprise Admin Console. For BigQuery, the entry points to `https://bigquery.googleapis.com/mcp`. Other Google data is reachable the same way, through Google's other remote MCP servers.